`stream.get_final_message()` gives Python code a simple route to Claude API cache diagnostics while streaming. Open the stream with the `diagnostics` argument, consume the text, then fetch the final message and examine its `diagnostics` just as you would without streaming. Here `client`, `SYSTEM` and the opted-in first response `r1` come from the first turn.

```python
with client.beta.messages.stream(
    model="claude-opus-5-6",
    max_tokens=1024,
    cache_control={"type": "ephemeral"},
    system=SYSTEM,
    messages=[
        {"role": "user", "content": "Summarize section 1."},
        {"role": "assistant", "content": r1.content},
        {"role": "user", "content": "Now summarize section 2."},
    ],
    diagnostics={"previous_message_id": r1.id},
) as stream:
    for text in stream.text_stream:
        print(text, end="", flush=True)
    r2 = stream.get_final_message()

if r2.diagnostics is None:
    print("No divergence detected.")
elif r2.diagnostics.cache_miss_reason is None:
    print("Comparison still pending.")
else:
    print(r2.diagnostics.cache_miss_reason.type)
```